Amara has Claude Code launch a long test script, and she wants the script to post a note back to the session when it finishes. She assumed she had to invent a shared secret and store it in her settings file.

Claude Code v2.1.228 or later already provides one. In sessions that bind an inbox socket, the endpoint where messages for a session are delivered, Claude Code exports `CLAUDE_CODE_MESSAGING_TOKEN` to hooks and Bash commands. Her script, run as a Bash command, reads the token from its environment and can send it when it posts to the socket. The socket's path is in `CLAUDE_CODE_MESSAGING_SOCKET`.

Her original plan would not have worked, because settings `env` blocks can't set `CLAUDE_CODE_MESSAGING_TOKEN`. If the token gets shared by accident, for example in pasted script output, she can revoke it.